**A Bash result from Claude's code execution tool has `"content": []`. That means the command printed nothing or failed, right?**

Neither. That inner list holds captured files, and an empty list only says that no files were captured. Printed output is in `stdout`. For a `bash_code_execution` call with input `{"command": "ls -la | head -5"}`, the result content looks like this (`stdout` shortened):

```json
{
  "type": "bash_code_execution_result",
  "stdout": "total 24\ndrwxr-xr-x 2 user user 4096 Jan 1 12:00 .",
  "stderr": "",
  "return_code": 0,
  "content": []
}
```

To judge success, read `return_code`: 0 means the command succeeded and a non-zero value means it failed. Error messages appear in `stderr`. A directory listing like this one leaves nothing in `$OUTPUT_DIR`, the per-call folder that files are captured from, so the empty list is expected.